**Matching published DeepSearchQA and BrowseComp results yourself**

A developer who wants to reproduce Claude's published agentic search numbers can do it with a harness written against the Messages API. Programmatic tool calling, server-side compaction and task budgets are the ingredients, and DeepSearchQA and BrowseComp are the benchmarks whose scores come out. The worked example is in the Claude Cookbook at platform.claude.com/cookbook, under the June 2026 title "Reproduce Claude's agentic search benchmark scores in the Messages API".